A translation bureau has edited `files.store` on its Docker Compose stack, and the developer is about to restart while translators are still working.

For self-hosted Claude Managed Agents, every change to `files.store`, the Files API (preview) storage setting, follows a fixed order. Stop your clients, and check from a separate terminal that no session is `running`. Wait 1 minute longer than `CMA_SANDBOX_MAX_IDLE`, or 2 minutes if you haven't set it, so idle sandboxes save their memory store files. Then, in the Compose terminal:

```bash
docker compose stop sandbox
docker compose up -d --force-recreate cma-server sandbox
docker compose logs cma-server | grep 'file store'
docker compose logs sandbox
```

The server log should report that the file store works, and the sandbox log should show `sessions get their files under /mnt/session`. Clients start again only after both checks pass.